**I interrupted an async tools session while my tool was mid-run. The tool finished and I sent its result, but nothing came of it. What happened?**

Most likely the server had closed the call already. In Claude Managed Agents (beta, header `managed-agents-2026-04-01`) with async tools, where the agent works while calls are open, the server can close a call that your code is executing, and an interrupt is one occasion for it. After that, it ignores the result you send.

Closing the call doesn't halt your code, which is why the tool ran to completion. A self-hosted worker can likewise still run a closed call. To notice the closure, watch for the error result that the server writes for that call.